The Admin API namespace in Anthropic's SDK groups the endpoints that manage a Claude Platform organization's members, workspaces, invites and API keys. Its base spelling is `client.organization`, as used in Python, and several languages spell it differently:

| Interface | Form |
| --- | --- |
| SDK, base form | `client.organization` |
| C#, Go | `client.Organization` |
| Java, Rust | `client.organization()` |
| PHP | `$client->organization` |
| `ant` CLI | `ant organization` |